**Q: I'm trying to find the ZMail JS SDK package so I can add Zoom Mail features to my app. It exists, right?**

No. The Zoom Mail Integration reference (`zmail-sdk.md`) in the zoom-apps-sdk skill of the partner-built Zoom plugin for Claude, kept in Anthropic's knowledge-work-plugins GitHub repository, marks this as important: there is no standalone "ZMail JS SDK". Zoom Mail integration is split across two other tools. The Zoom Mail REST API handles server-side email operations, such as sending messages and creating drafts. The Zoom Apps SDK is what you use to build mail plugins, meaning apps that run inside the Zoom client. Pick the REST API for backend work and the Zoom Apps SDK for something the user sees inside Zoom.